**`allowedRoots` extends the reach of five tools**

`allowedRoots` in TypeScript (Python: `allowed_roots`; Go: `AllowedRoots`) is an option of `AgentToolContext`, the object that defines the working directory and path policy for tool calls on a self-hosted Claude Managed Agents (beta) worker. Each directory added to it becomes reachable by `read`, `write`, `edit`, `glob` and `grep`, in addition to the working directory. The option changes nothing for `bash`, since it is a guardrail on file tools and not a sandbox.